Storm nights are when an electric utility's outage-update assistant gets most of its questions, and its developer wants it reachable above all else. It runs Claude Haiku 4.5 on Amazon Bedrock.

Bedrock gives Claude Sonnet 4.5, Haiku 4.5, Opus 4.5, and later models two endpoint types. A global endpoint routes requests dynamically for maximum availability, which matches this assistant's priority. A regional endpoint serves another goal: it guarantees that data is routed through specific geographic regions, and it costs 10 percent more than global. With no such routing requirement, the developer picks global and skips the premium.

Before writing the setup, he checks which Bedrock interface the code calls. The implementation details differ: "Claude in Amazon Bedrock" covers `bedrock-mantle`, and "Claude on Amazon Bedrock" covers `bedrock-runtime`.